The "Agent Builder" workflow in the archived riv2025-long-horizon-coding-agent-demo runs the coding agent on a GitHub issue. The issue is created with `gh issue create` and given a rocket reaction through `gh api`. A 5-minute poller then picks it up, or `gh workflow run` triggers it immediately, with `ISSUE_NUM` replaced by the issue number.

```bash
gh issue create --repo KBB99/riv2025-long-horizon-coding-agent-demo \
  --title "[MVP] Canopy Build" \
  --body "Build the Canopy app as specified in BUILD_PLAN.md."
gh api repos/KBB99/riv2025-long-horizon-coding-agent-demo/issues/ISSUE_NUM/reactions -f content=rocket
gh workflow run "Agent Builder" --repo KBB99/riv2025-long-horizon-coding-agent-demo -f issue_number=ISSUE_NUM
```